**We have pharmacy dispensing logs, audio of counseling sessions and some old x-rays. My understanding is that all of those are source data, not just the charts. Am I correct?**

Yes. The NIH/FDA clinical trial protocol template in Anthropic's anthropics/healthcare repository names pharmacy dispensing records, audio recordings of counseling sessions and x-rays among its examples of source data, the original records needed to reconstruct and evaluate a trial. Its list also includes hospital records, clinical and office charts, laboratory notes, memoranda, participants' memory aids or evaluation checklists, recorded data from automated instruments, microfiches, photographic negatives, and microfilm or magnetic media. Copies or transcriptions qualify when certified after verification as accurate and complete. Participant files and records kept at the pharmacy, laboratories and medico-technical departments involved in the trial are listed too. The examples are not exhaustive.